**Q: People at my new job keep saying MQL and SQL. How does the marketing plugin's performance-report skill define them?**

In this skill from Anthropic's knowledge-work-plugins repository, marketing qualified leads (MQLs) are leads that meet marketing qualification criteria, and their count speaks to top-of-funnel effectiveness. Sales qualified leads (SQLs) are the MQLs that sales has accepted, which makes them a measure of lead quality. Dividing one by the other gives the MQL to SQL conversion rate, SQLs / MQLs, which the skill reads as a sign of marketing-sales alignment and lead quality. If marketing passes along 200 MQLs and sales accepts 50, the rate is 25%.